Dmitri writes video encoding software. His encoder is slow, and he wants to hand each incoming call frame to another thread instead of working on it the moment it arrives.

The Zoom Video SDK for Linux supports this asynchronous processing through reference counting on `YUVRawDataI420`, the raw video frame object passed to `onRawDataFrameReceived`. The Zoom plugin's Linux guide in anthropics/knowledge-work-plugins shows the pattern:

```cpp
// Reference counting for async processing
if (data->CanAddRef()) {
    data->AddRef();
    // Process in background thread
    data->Release();
}
```

There are four steps, in order. Dmitri first checks `data->CanAddRef()`, and only when it returns true does he call `data->AddRef()` to take a reference. He then processes the frame in the background thread. After the processing, he calls `data->Release()` to give the reference back.